A workflow that should run in isolation, a prompt that gets repeated often, or a quick action triggered by a slash command is best packaged as a Claude Code skill, according to the claude-automation-recommender skill in the claude-code-setup plugin of anthropics/claude-plugins-official. Isolation uses `context: fork`, and quick actions are invoked as `/skill-name`. The same recommendation covers generating docx, xlsx, pptx or pdf documents, project-specific tasks that take arguments, and applying templates or scripts, which works because a skill can bundle supporting files.